HIPAA eligibility does not extend to threshold compaction, the Claude Messages API beta in which the API writes a summary of older context once input tokens reach a configured trigger. The feature's status under HIPAA is "Not eligible." Its other data handling status is more favorable: threshold compaction is eligible for zero data retention (ZDR). That ZDR eligibility comes with a qualification, because restrictions apply to Covered Models.